`BetaOrganizationTunnelCertificate` is the object returned by Get Tunnel Certificate, the deprecated Claude Admin API endpoint that retrieves one certificate registered on an MCP tunnel and will be removed after a migration window. An example 200 response has seven fields: `id`, `archived_at`, `created_at`, `expires_at`, `fingerprint`, `tunnel_id` and `type`.

```json
{
  "id": "tcrt_01JmWq4ZxnBvR7tKpY2sLdH9",
  "archived_at": "2024-11-01T23:59:27.427722Z",
  "created_at": "2024-10-30T23:58:27.427722Z",
  "expires_at": "2024-10-30T23:58:27.427722Z",
  "fingerprint": "9f86d081884c7d659a2feaa0c55ad015a3bf4f1b2b0b822cd15d6c15b0f00a08",
  "tunnel_id": "tnl_01Hx9Kp2RtQvMn3sWbYdLcF8",
  "type": "tunnel_certificate"
}
```